Someone at a warehouse inventory assistant once disabled a key by mistake during a cleanup, and nobody noticed for hours. The team now wants a signal for that kind of failure, and another for trouble with the storage buckets it provides to Anthropic.

Organization webhooks, in beta on the Claude API with the header `webhooks-2026-10-07`, offer an event group for each. Encryption key events concern customer-managed encryption keys. Anthropic sends `external_key.failed` when the organization's key management service (KMS) keeps refusing a key, and `external_key.recovered` when the key works again. Only a real refusal starts these events, and there is no test event.

Customer-owned storage events follow Anthropic's daily check of each bucket: they fire when a bucket fails the check and when it passes again. The team lists the wanted event types in its endpoint's `enabled_events`.